Anthropic's post "Preparing your security program for AI-accelerated offense" offers a practical starting point for AI alert triage. A team picks one noisy rule with a known-high false positive rate and wires a frontier model into its alert stream, with read-only access to the underlying data. The model produces a structured disposition for every firing, and the team measures agreement against a human reviewer for two weeks. If the agreement rate is tolerable, the team expands to the next rule. Anthropic says trying to automate the whole queue at once is not worth it.